A dental-supply distributor wants an agent that reads sales charts, and its lead developer would like to build on the same footing as a published chart-reading test so that the results mean something for her design. That footing is Claude Managed Agents. Anthropic measured Chartography, Surge AI's 2026 chart-reading benchmark, with its own implementation on Claude Managed Agents in the standard cloud sandbox, using the complete released set of 100 questions. Some configurations added an advisor, a second model that the working model consults, and those used the Managed Agents advisor. The dates differ by model: Claude Opus 5 alone ran on August 6 and 9, 2026, and Claude Opus 5.5 ran on September 20, 2026. An agent on Managed Agents with the standard sandbox therefore shares the platform that produced those scores.